**Q: I'm reading through Anthropic's Small Business plugin on GitHub. What mistakes does the onboarding skill warn Claude about?**

The onboarding skill is called smb-onboard, and it is part of the Small Business plugin in the repository anthropics/knowledge-work-plugins. Its reference file, gotchas.md, lists five mistakes for Claude to avoid during setup. The first is skipping the prove-value step, a live demo run after a tool is connected. The second is asking all five interview questions at once. The third is saving the owner's business profile without showing it first. The fourth is pitching the platform instead of the capability, and the fifth is recommending a vendor simply because it is the one the plugin supports. Each mistake comes with a reason and a bad and good example.